**Q: Spotify built Fleet Management specifically for Claude, didn't it?**

No, Fleet Management came first. Spotify introduced it in 2022 as a framework for applying code changes across dozens, hundreds or thousands of repositories at once, and it was the company's first major step toward large-scale automated code changes. The Claude Agent SDK was integrated into that existing infrastructure later, in July 2025. At the time of Anthropic's customer case study on Spotify, around half of Spotify's pull requests were being driven through Fleet Management. That share describes the Fleet Management system, while the case study separately credits the Claude-based agent with more than 650 merged pull requests per month.